**If nine subagents are finished and one is still grinding away, what does the session status say?**

It says `running`. In a Claude Managed Agents multiagent session (beta), session status aggregates the statuses of the session's threads, so a single `running` thread makes `session.status` read `running`, however many others have gone quiet.

To find the busy one, list the threads and look at each thread's own `status`, which is one of `running`, `idle`, `rescheduling` or `terminated`. In Python:

```python
client.beta.sessions.threads.list(session_id)
```

`rescheduling` follows a retryable error, while `terminated` covers cases such as an archived thread or an unrecoverable error.